Memory in @Claude's configuration model is per agent scope and never inherited. An agent scope is an agent overlay bound to a Slack workspace or a single Slack channel, and each one has its own isolated memory store. The `config-guide` skill of Anthropic's claude-tag-troubleshoot plugin sets this apart from fields such as skills, plugins and custom instructions, which do pass from parent to child scopes.